**I'm working out the budget for Enterprise Frontier Safeguards. What storage can we bring, and who charges us for it?**

For Anthropic's Enterprise Frontier Safeguards (EFS), where you supply the storage that holds your inputs and outputs, you can use Amazon S3 or Google Cloud Storage in your own account. Which one you can use depends on where you use Claude. Your cloud provider bills you for that storage as usual. The bill includes reads, writes, and key operations, plus any applicable network transfer.